Some idle threads have calls that the server will close the next time the thread runs, so a reconnecting client leaves them off its pending list. In Claude Managed Agents sessions with async tools, a beta feature, the client spots these threads by pairing each idle thread with its latest `session.thread_status_idle` event through `session_thread_id` (C# and Go: `SessionThreadID`; PHP: `sessionThreadID`; Java: `sessionThreadId`). The marker to look for on that event is `retries_exhausted`.